The sales team at a furniture maker uses laptops with no git installed, and the administrator wants to offer them a catalog of in-house Claude Desktop plugins without adding developer tools to every machine.

A `url` plugin marketplace fits. Claude Desktop v1.32352.0 (2026-08-17) added `url`, then in beta, as a value of `allowedPluginMarketplaces[].source`. It describes a hosted `marketplace.json` manifest whose plugins are zip archives, fetched over HTTPS with no git needed on the device. The administrator sets `url` to the manifest address and leaves out `repo`, `ref` and `path`, which do not apply to this kind of marketplace. In JSON configuration:

```json
{
  "plugins": {
    "marketplaces": [
      {
        "source": "url",
        "url": "https://plugins.example.com/marketplace.json"
      }
    ]
  }
}
```

If `installationPreference` is `auto_install` or `required`, the entry also needs `manifestSha256`. Version 1.40609.0 (2026-08-27) removed the Beta label from `allowedPluginMarketplaces`.